Dmitri runs infrastructure for a logistics company, where two dependency bots open pull requests all night. He wants Claude to review pull requests from people and leave the bots' alone, and he wants a second task that handles only branches beginning with `infra/`.

The GitHub trigger on a Claude Code cloud scheduled task, a research preview feature formerly called routines, lets him filter pull requests. Each filter pairs a field, such as Author or Head branch, with one of six operators: equals, contains, starts with, is one of, is not one of, or matches regex.

For the first task he sets Author **is not one of** the two bot usernames. For the second he sets Head branch **starts with** `infra/`. If he reaches for **matches regex** later, he should remember that it tests the entire field value. Every condition on a trigger must match before a session starts.